Archera's connector for Claude lets users inspect cloud commitments individually. It shows which commitments are active, which are expiring and which are underutilized. For a given commitment, users can also see its daily utilization and the resources that it covers. The commitments Archera manages include Reserved Instances, Savings Plans and Committed Use Discounts across AWS, Azure and Google Cloud.